**`Fn::Select`: fix and exception**

`Fn::Select` appears in the error when a CloudFormation deploy for Enterprise Frontier Safeguards (EFS, beta) customer-owned storage stops at once. It means that the stack's name doesn't match `RoleDigest`. Nothing has changed at that point, so run the command from the Claude Console's **Connect storage** dialog exactly as shown. One case differs: if you were updating a stack with another name, leave that stack as it is and contact your Anthropic account team.